**Q: How does `speed: "fast"` behave on Claude Opus 4.8 versus Claude Fable 5.2?**

On Claude Opus 4.8 it returns an error, because fast mode isn't available there. On Claude Fable 5.2, a Messages API request with that setting can run in fast mode and is then charged at fast mode prices.

For a migration, that leaves three cases:

- **No `speed: "fast"` in the request:** Change nothing, because fast mode is opt-in.
- **The setting is present and you don't want fast mode:** Remove `speed`. If you do want it, check what to send on your platform and re-baseline cost.
- **The request still goes to Claude Opus 4.8, such as a retry:** Leave `speed` out.

In Claude Managed Agents, remove `speed: "fast"`.